**Briefing: the "Claude Code for Financial Services" webinar**

*What it is.* "Claude Code for Financial Services: Learn from Boris Cherny, Head of Claude Code" is a webinar that claude.com offers on demand. Its listing calls it a hands-on session built for FSI engineering teams, where FSI refers to financial services.

*Who it is for.* The stated target audience is "Technical teams looking to deepen their Claude Code deployments."

*Who speaks.* The session is headed by Boris Cherny. The webinar's page on claude.com describes him as "the inventor of Claude Code" and gives his title as Head of Claude Code at Anthropic. Two other Anthropic speakers are featured with him:

- Brigitte Canty, GTM (go-to-market) for Financial Services
- Charmaine Lee, Applied AI

*What is shown.* The webinar features live demonstrations of two tools, Claude Code and the Agent SDK, powering real workflows. According to the listing, the demonstrations span a range of agents. At one end are SWE (software engineering) agents, which accelerate development. At the other are compliance agents and claims agents, which automate complex review processes.

*In one line.* An on-demand, hands-on claude.com webinar has Boris Cherny and two Anthropic colleagues as its speakers, financial services engineers as its audience, and live demonstrations of SWE, compliance, and claims agents as its examples.